**Q: `unsupported_region` came back from the Claude Admin API while registering Cloud Storage. Where's the list of allowed locations?**

Open **Connect storage** in the Claude Console, on the Data retention page with **Organization** selected. That dialog lists the Google Cloud regions supported for customer-owned storage in Enterprise Frontier Safeguards (beta).

The `region` field in `provider_config` has to name a single supported region. Dual-region and multi-region locations aren't accepted for a Google Cloud External Storage, which is Anthropic's record of your bucket. After an `unsupported_region` failure, found in `error.details.error_code`, send the registration again with `"region": "us-east5"` or another region from the dialog. Anthropic recommends `us-east5` because it reads and writes your bucket from there, and a bucket in another region can affect your network transfer costs.